**Reference: languages in Claude's voice mode**

Voice mode is the feature of the Claude apps for spoken conversations with Claude. Its language support is the same on all plans and covers Claude Mobile, Claude Desktop, and the web. Every language other than English is in beta.

*Supported languages, alphabetically*

- A to C: Amharic, Arabic, Belarusian, Bosnian, Bulgarian, Cantonese, Catalan, Chinese (Mandarin), Croatian, Czech
- D to H: Danish, Dutch, Egyptian Arabic, English, Estonian, Finnish, French, German, Greek, Hebrew, Hindi, Hungarian
- I to N: Indonesian, Italian, Japanese, Kannada, Korean, Latvian, Macedonian, Malay, Marathi, Norwegian
- P to S: Persian, Polish, Portuguese, Romanian, Russian, Serbian, Slovak, Slovenian, Spanish, Swahili, Swedish
- T to U: Tagalog, Tamil, Telugu, Thai, Turkish, Ukrainian, Urdu

*Where the voice language is set*

| Platform | Path |
|---|---|
| Mobile | Settings > Voice and dictation, then "Language" under Voice mode |
| Web and desktop | Settings > Capabilities, then Voice > Spoken language |
| Web and desktop, when Voice is missing from Capabilities | Settings > General, then Voice > Language |

The label on the web and desktop depends on the page: it reads Spoken language under Capabilities and Language under General.

*A related feature for face-to-face conversations*

The voice language setting governs the language in which a person talks with Claude. Someone who instead needs to talk in person with a speaker of another language can use live translation on their phone.